**My first Claude Code Analytics API call ended with `"next_page": null`. Did something fail?**

No. A null `next_page` next to `"has_more": false` means that you already have the last page. A response from `/v1/organizations/usage_report/claude_code` is a JSON object with three top-level fields: `data` is the array of usage records, `has_more` says whether another page exists, and `next_page` holds the cursor for fetching that page. A day that fits on one page looks like this, with the record shortened:

```json
{
  "data": [
    {"date": "2025-09-08T00:00:00Z", "terminal_type": "vscode"}
  ],
  "has_more": false,
  "next_page": null
}
```

Read the metrics from `data`, and check `has_more` before deciding whether to make another request.